A parent organization that verifies its children's Access Transparency transparency logs (beta) with a parent-organization key runs a separate verifier copy per child, because each organization has its own log and origin string. Each child's UUID should come from the Claude Console, never from the Compliance API responses under verification. Switch to the child in the account menu and open `platform.claude.com/settings/organization`, or check the parent's list of organizations. That UUID goes to `axt-verify` as `--org`, alongside a separate `--state` file. The tool builds the expected origin from it and refuses signed checkpoints showing another origin line.